A release engineer sandboxes a packaging step, and it fails when it tries to save its output. He had assumed that writing worked like reading, open unless blocked.

In Anthropic Sandbox Runtime (`srt`), writing follows an allow-only pattern. Write access is denied everywhere by default, paths such as `.` or `/tmp` must be explicitly allowed, and an empty allow list means no write access. The fix is to list the paths in `~/.srt-settings.json`:

```json
{
  "filesystem": {
    "allowWrite": [".", "/tmp"]
  }
}
```

Precedence also runs the other way from reads. For writes, `denyWrite` takes precedence over `allowWrite`, so a path that both cover is not writable. For reads, which are allowed everywhere by default, `allowRead` takes precedence over `denyRead`, unless the `denyRead` entry is more specific than the allowed region around it.